Three things are meant to stay attached to every answer about world events: the sources behind it, the times at which the observations were made, and any gaps in the data. Keeping them there is the job of the skills included in World Monitor, a plugin that brings global intelligence into Claude. This account of what the skills do comes from the plugin's own listing in the Claude marketplace.